Three supplier orders from a flower wholesaler's purchasing agent are on hold for the buyer's decision. The developer's first idea is to post a chat message saying "yes to roses, no to tulips" and hope that the agent sorts it out.

Claude Managed Agents (beta) has a dedicated event for this. For each tool call whose `evaluated_permission` is `"ask"`, meaning that it waits for approval, send a `user.tool_confirmation`. Put the tool-use event's ID in `tool_use_id`, set `result` to `"allow"` or `"deny"`, and use `deny_message` to explain a refusal. One `events` request can carry several confirmations, as in this Python SDK call:

```python
client.beta.sessions.events.send(
    session_id,
    events=[
        {"type": "user.tool_confirmation", "tool_use_id": roses_event_id, "result": "allow"},
        {
            "type": "user.tool_confirmation",
            "tool_use_id": tulips_event_id,
            "result": "deny",
            "deny_message": "Tulip stock is full until next week.",
        },
    ],
)
```

Confirming an event whose outcome is not `ask` returns a 400 error.